**Review questions for string values in an `anthropic_beta_agent` configuration**

Several nested strings in the `anthropic_beta_agent` resource of the Anthropic Terraform provider carry limits or conditions. A reviewer of a Managed Agents configuration can check them with the following questions.

**Is the role ARN within its limit?** When runs of the agent use an AWS role, `execution_identity.aws_role` holds an optional `role_arn` string, the ARN of the IAM role. Its maximum length is 2048 characters, and the documented sample reads "arn:aws:iam::123456789012:role/my-agent-runner".

**Does each MCP server have its `url` block?** That nested block is required in every `mcp_servers` entry, while both attributes inside it are optional. The `name` must be unique and between 1 and 255 characters, and it is the value that `mcp_toolset` configurations reference. The inner `url` attribute is the server's endpoint URL and is marked Sensitive in the schema.

**Where is the advisor model named?** The `multiagent` attribute, which configures orchestration, has two optional nested blocks, `coordinator` and `multiagent_20261001`, and each has a place for an advisor's model:

- `multiagent.coordinator.agents.advisor`, inside an entry of the coordinator's agent list
- `multiagent.multiagent_20261001.advisor.enabled`, under the setting for whether the session's primary thread can consult an advisor model

In both places the attribute is an optional string called `model` that holds a Claude model id.

**Is that model allowed to advise this agent?** The same condition applies at both paths: the chosen model must be permitted as an advisor for the agent's own model, which is the one given in the resource's required `model.id`.